Halfway through adding reasoning to a warehouse shift-swap checker, a C# developer stalls. The request property expects one general type, her settings object is a different class, and she is hunting for a constructor to put one inside the other.

No such step exists in the Anthropic C# SDK. The `Thinking` property of `MessageCreateParams` takes a `ThinkingConfigParam?`, which converts implicitly from the concrete variant classes. The variant for adaptive thinking, where Claude chooses when and how much to think, is assigned directly:

```csharp
using Anthropic.Models.Messages;

var response = await client.Messages.Create(new MessageCreateParams
{
    Model = "claude-opus-5-6",
    MaxTokens = 16000,
    Thinking = new ThinkingConfigAdaptive { Display = Display.Summarized },
    Messages = [new UserMessageParam { Content = "Can Ana and Luis swap Friday shifts?" }],
});
```

`ThinkingConfigAdaptive` needs no wrapper around it, and `Display.Summarized` asks for the thinking text to be returned.